Content vocabulary is the first of two default prerequisites in the social studies reference of Anthropic's `k12-lesson-differentiation` skill. It means the specific terms needed to access a lesson's sources and tasks, and the reference calls them the primary gate. Claude is told to extract the 4–6 key terms from the lesson's own source material, and these become the word bank. Vocabulary counts as "a prerequisite gate, not just a UDL feature."